Permission to work with a Foundry resource comes from a role assignment in Azure, separate from holding a subscription. A new engineer joining a project built on Claude in Microsoft Foundry needs an active Azure subscription, needs to be able to reach the Foundry portal (https://ai.azure.com/), and also needs a role for that resource under Azure role-based access control (RBAC). Roles that meet the requirement include **Cognitive Services User** and **Foundry User**.